Wen is writing a thin HTTP wrapper for her logistics company's internal tools. One method looks up which organization an Anthropic key belongs to, and her request builder needs each header marked as mandatory or not. She is unsure how to treat the version header.

The method calls the Claude API's Get Current Organization endpoint, `GET /v1/organizations/me`. Its list of headers has a single entry: `anthropic-version`, a string, and it is optional. Wen can therefore mark it as an optional string in her wrapper. When she does send it, the request looks like this, with the API key passed separately as a Bearer token in `Authorization`:

```bash
curl https://api.anthropic.com/v1/organizations/me \
    -H 'anthropic-version: 2026-10-21' \
    -H "Authorization: Bearer $ANTHROPIC_API_KEY"
```

Here the version value is `2026-10-21`.